**An error where a slower answer was expected**

Someone used to Claude Opus 4.6, which drops to standard speed when sent `speed: "fast"`, might assume that Claude Opus 4.7 does likewise. It does not: a `claude-opus-4-7` request carrying that option fails outright. Sending the request at standard speed still works, and moving to Claude Opus 5 or Claude Opus 4.8 was the named route to retain the faster option. The cause was the removal of fast mode for Claude Opus 4.7 on July 24, 2026.